**How a self-hosted Claude Managed Agents server bounds session size**

A self-hosted Claude Managed Agents server has two byte limits that can end a very long or very large session permanently. One governs what the server loads from a thread's history, and the other governs what it sends to the model.

The first is `limits.max_event_read_bytes`, with the environment variable `CMA_LIMITS__MAX_EVENT_READ_BYTES`. It caps how many bytes of a single thread's events the server reads into memory. When a turn reads a thread that is larger than the cap, the session is over. The default is `0`, which does not mean unlimited: it tells the server to derive the cap from the container's memory limit. An operator finds the resulting number on the `event read limit` line of the startup log.

The second is `limits.max_model_request_bytes`, or `CMA_LIMITS__MAX_MODEL_REQUEST_BYTES`. It caps the bytes of messages in one model call and defaults to `67108864`, which is 64 MiB. Oversized messages get two chances first. The server drops images and PDFs, then summarizes, and the session ends only if the messages still don't fit. Raising this value is appropriate only when calls go to a model gateway that accepts larger ones.

An operator who moves either limit off its default should choose 1 MiB or more.

The read limit is tied to memory for a practical reason: increasing the setting alone can make the server run out of memory. Longer sessions call for a larger container memory limit instead. A limit of 6 GiB yields a read limit of 1 GiB, and a limit of 10 GiB yields 2 GiB.